A developer working on a release-notes bot for a logistics company has already stored a GitHub credential on the platform. She is unsure where that stored credential goes and where the token for the code checkout goes when she starts the agent on a repository.

Claude Managed Agents gives each its own place. A vault is a container for credentials, and in a GitHub integration it holds the GitHub MCP credential. In the Java SDK, under `client.beta()`, it is attached to the session with `.addVaultId(vault.id())`. The mounted repository is a session resource that carries its own GitHub token, such as a `ghp_...` value, in `authorizationToken`.

```java
var session = client.beta().sessions().create(SessionCreateParams.builder()
    .agent(agent.id())
    .environmentId(environment.id())
    .addVaultId(vault.id())
    .addResource(BetaManagedAgentsGitHubRepositoryResourceParams.builder()
        .url("https://github.com/org/repo")
        .mountPath("/workspace/repo")
        .authorizationToken("ghp_your_github_token")
        .build())
    .build());
```

Her session therefore gets the vault ID on the session builder and the token on the repository builder.